Line up reviewers inside your own organization before you enable Enterprise Frontier Safeguards (EFS, beta) on a Claude Platform on AWS workspace. They will need to read the Safety Cases that Anthropic sends to your storage, because Anthropic's small, specialized review team no longer examines new prompts and responses from that workspace after the change takes effect. The setting behind this handover is Anthropic Human Review. Saving EFS in the Claude Console switches it off for the workspace, and it stays off for as long as the workspace is on EFS.